Passing work from one named agent to another, without a direct call between them, takes an external router in Anthropic's managed-agent templates for financial services. A firm can use its own Temporal, Airflow or Guidewire event bus for this. The router picks up the `handoff_request` that the first agent puts in its output and delivers it to the target session as a new steering event. The `anthropics/financial-services` repository also supplies a reference router, which checks payloads against a schema, accepts only targets on a hard allowlist, and describes its threat model in a header comment: `scripts/orchestrate.py`.